**When to use a Claude Code project**

Projects, in public beta on Pro, Max, Ultra, Team, and Enterprise, are ongoing Claude Code conversations in which Claude starts parallel sessions called threads. They fit work with three traits. It spans many tasks over days or weeks. It should keep running when your machine is off. And you would rather describe it once than dispatch and track each session yourself.